**Schema constraints for MCP elicitation**

MCP elicitation schemas, which describe the native form a server asks a client to show, are deliberately limited, according to Anthropic's `build-mcp-server` skill. Objects must be flat, with no nesting and no arrays of objects. Only primitives are allowed: `string`, `number`, `integer`, `boolean` and `enum`. String formats are limited to `email`, `uri`, `date` and `date-time`. The `title` and `description` on each property become the form labels.

```typescript
requestedSchema: {
  type: "object",
  properties: { confirm: { type: "boolean", title: "Confirm deletion" } },
  required: ["confirm"],
},
```